A team that has hit the customization limits of Zoom's pre-built video components can swap them for its own UI without rewriting how tokens are issued. JWT generation is kept, the same session/token architecture carries over, and the UI Toolkit is replaced by custom UI. That is how the partner-built Zoom plugin for Claude describes moving from the Zoom Video SDK UI Toolkit to the raw Zoom Video SDK, and it names the zoom-video-sdk skill as the place to find the migration guide.